**What happens after `dlp_request_denied`**

The `dlp_request_denied` error code, which an LLM gateway returns to refuse a message for its content, stops a Claude Desktop on 3P session from resending the refused request. The message itself remains in the conversation, though, and every later request carries it until the user edits it in the Claude tab, selects **Rewind** in Code, or starts a new task or session. For that reason the gateway should inspect the whole conversation in each request, not just the newest message.